A data engineer comes back from a meeting to find that Claude's follow-up on her pull request has paused. Claude Code shows `is still waiting on an error`, and the message says that a sign-in failed. Her instinct is to type "try again".

The follow-up is a watch, which `/ship` and `/steward` run on a pull request under a set of limits. When a watch shows `is still waiting on an error` or `is waiting. Claude's last turn`, and the text reports a failed sign-in or failed access, the first job is to look up the error printed above the message and fix it.

Sending Claude a message does trigger a retry right away. It has a side effect that she should weigh before typing: a message from her can lift the watch's limits for that turn.